Two neighbourhood yoga studios have merged, and Hana, the office manager, must combine their Mailchimp contacts into a structure that will still make sense in a few years. Each studio labelled its members differently.

For this job the Mailchimp Skills – Automations.app plugin in the Claude marketplace offers `mailchimp-audience-architecture`. Per the plugin's listing, the skill designs Mailchimp audiences, tags, groups and merge fields, the building blocks for organizing contacts, for either a new setup or a consolidation. Hana's merger is the consolidation case.

The listing also says when to pick it: "Choose this for durable contact organization rather than a one-off target list." If Hana only needed the recipients for next Saturday's workshop email, this skill would not be the intended fit. Since she wants a lasting arrangement for both studios' members, she adds the plugin to Claude and uses this skill for the design.